**Session override: supported model accepted, retired model rejected**

A session override names a model at session creation in Claude Managed Agents (beta). With a supported model, it replaces the agent's retired model for that session, so the session can be created even though the agent's own model is gone. The replacement covers that one session. With a retired model, the request returns a 400 error, which is also the response to any request that sets a retired model on an agent.